The report spec of the Claude Security plugin for Claude Code requires every finding in CLAUDE-SECURITY-RESULTS.md to cite a real `file:line`, in a form such as `path/to/file.py:123`. Its reasoning is that a finding pointing at the wrong line costs the reader more than a missed finding does, because the reader loses trust in the rest of the report while chasing the bad location.